**Q: Claude's long answers get cut off in my Java tool runner. Can I redo just that turn with more room, without looping forever?**

Yes. With the beta tool runner in Anthropic's Java SDK, which automates tool calls for the Claude API, detect the `max_tokens` stop reason, stop at a ceiling you choose, and otherwise double the limit. Given a `BetaToolRunner` named `runner`:

```java
long ceiling = 8192;

for (BetaMessage message : runner) {
    if (BetaStopReason.MAX_TOKENS.equals(message.stopReason().orElse(null))) {
        long current = runner.params().maxTokens();
        if (current >= ceiling) {
            break;
        }
        long doubled = Math.min(current * 2, ceiling);
        runner.setNextParams(runner.params().toBuilder()
            .maxTokens(doubled)
            .build());
    }
}
```

`setNextParams()` keeps the truncated message out of the history, so the same conversation prefix is sent again with the larger budget. The loop converges because only truncated turns change state. Normal turns are appended automatically, and the runner exits once no tool calls remain. The 8192 ceiling is an example value.